**When the cache costs arrive after enabling fast mode mid-turn**

Two different prompt cache costs can arrive at two different moments in Claude Code. One is a fresh cache caused by a model switch, which begins with the very next request of the turn still in progress. The other is the fast mode cache write, which waits until the first request of the following turn, since the current turn completes at standard speed. Both follow from running `/fast` while Claude is working, and the earlier one occurs only if `/fast` also changes your model.